A designer at Anthropic has recorded a long, high-resolution screen capture of a tool built with Claude Code. The file is large, and he wonders whether to commit it next to the write-up.

The claude-code-playground repository, where Anthropic DevRel shares Claude Code setups, skills and demos, covers this in its entry README template, `_template/README.md`. The heading "Demo" asks for a screenshot, a GIF or a short video, or a link to one of these. It adds a size rule: "Keep binary assets small; link out for anything large."

Binary assets here are files such as images and videos. The designer has two options that fit the template. He can include a small screenshot, GIF or short clip, or he can put a link to the large recording under "Demo" and leave the file itself out of the repository.